A penetration tester has an idea: if a proxy adds a secret to outgoing requests, a request type that makes the server repeat the request back might reveal that secret to the sandboxed client.

`srt-proxy`, the standalone HTTP proxy in Anthropic's Sandbox Runtime (srt), blocks this. It refuses `TRACE` and `TRACK` requests itself with `405` (deny code `method_refused`), on plain HTTP and inside a terminated tunnel. It doesn't ask the decider, the separate process that rules on requests, because the echoed response would return a decider-supplied credential to the client.

The tester will see `405` for `TRACE`. In practice `TRACK` doesn't get that far: the HTTP parser of Node and of Bun 1.4 rejects it as an unknown method with `400` and no deny code, before any proxy code runs. Under Bun 1.3 the connection is closed without an answer.